For an external OIDC identity to receive an Anthropic OAuth access token, an authorization rule checks its match conditions and then mints the token for the target it resolves. The token covers one workspace only, taken from those where the rule is enabled, and the caller selects which one during the exchange if several qualify. In the Claude API this rule appears as a `BetaFederationRule` object, which is also the response of the beta Update Federation Rule call.